The first lines of every reply go missing when a museum's developer tries out an audio-tour scriptwriting agent from the shell. His script posts the request to a Claude Managed Agents session and only then starts listening.

The order is the cause. In the Anthropic CLI, `ant beta:sessions:events stream` delivers only the events emitted after the stream opens. Whatever the session produced between his send and his listen never reaches him through that stream.

He should swap the two steps, a pattern called stream-before-send:

1. Open the stream with `ant beta:sessions:events stream --session-id "$SID"` and keep it open.
2. Pause briefly, since `ant` prints nothing when the stream connects.
3. Send the kickoff `user.message` with `ant beta:sessions:events send --session-id "$SID"`.
4. Read events from the stream opened in step 1.

Here `$SID` holds the session's ID.